**Q: Which Claude Enterprise settings will hurt if we get them wrong at launch?**

Four settings in a Claude Enterprise rollout are hard to undo:

1. Domain claiming
2. How many organizations you run
3. The group mapping
4. Retention

Review these four before your stakeholder kickoff, the meeting where you walk stakeholders through the rollout plan. Each one should be in one of two states by then. Either it is decided, or it is on an owner's desk with a decide-by date attached. You can therefore hold the kickoff with retention still open, for example, provided that a specific owner has the decision and a date by which to make it.